Before switching a Claude Code or Claude Agent SDK harness over to Claude Opus 5, upgrade Claude Code and any SDK version that the project has pinned. The reason is that older Claude Code versions lack the fixed limits on subagent depth, concurrency and spend, and Claude Opus 5 delegates to subagents more readily than prior models. These deterministic caps are the environment variables `CLAUDE_CODE_MAX_SUBAGENT_SPAWN_DEPTH` and `CLAUDE_CODE_MAX_CONCURRENT_SUBAGENTS`, plus the SDK option `max_budget_usd`, which TypeScript code writes as `maxBudgetUsd`.